**Stored Specimens and Future Research in the Clinical Trial Protocol Skill**

The clinical-trial-protocol skill in Anthropic's anthropics/life-sciences repository generates clinical trial protocols for devices or drugs. Its guidance for protocol Section 10.4, Future Use of Stored Specimens and Data, treats later research on a participant's samples as a choice separate from joining the trial.

Consent for future use is optional. It is gathered either in its own section of the informed consent form (ICF) or on a separate consent form. A person may agree to the study and decline future use, and declining has no impact on study participation.

The protocol then describes what may happen to stored biospecimens such as blood, tissue and other samples. They are coded or deidentified. The future research is unspecified at the time of consent and may include genetic or genomic work, biomarker discovery or other exploratory research. Specimens may be shared with other researchers, both academic and commercial, and commercial use is possible without financial benefit to the participant. Results of that later research are not returned to participants unless they are clinically actionable and the institutional review board (IRB) approves.

Storage terms must be specified. The guidance offers "Specimens stored for up to 15 years" and "indefinitely" as example durations, and names a biorepository or a sponsor facility as the location. Contact information is held apart from the specimens, and a participant may be re-contacted for additional studies if they consented to that.

Withdrawal stays open at any time. A participant may withdraw consent for future use and ask for the specimens to be destroyed, and they are destroyed on request. Data already generated from those specimens may be retained.